**I'm new to reviewing journal entries and my team uses Anthropic's finance plugin. What basic mechanics should I verify before I approve something?**

The review checklist in the plugin's journal-entry-prep skill opens with four checks of that kind. Confirm that debits equal credits, which means the entry is balanced. Make sure the accounting period is correct and that nothing is posting to a closed period. Verify that the account codes exist and are appropriate for the transaction. Then check that the amounts are mathematically accurate and supported by calculations. The checklist has 12 items in total, and all of them are to be verified before approval. The remaining ones cover matters such as coding, auto-reversal and supporting documentation.